# Questions and answers on gap-surfacer's safeguards

These answers concern the gap-surfacer skill, which tracks policy gaps and notifies their owners in the regulatory-legal plugin of Anthropic's claude-for-legal repository.

**Why can't Slack notifications go out automatically?**
The skill's position is that auto-sending without confirmation is the most irreversible action in the plugin. The content may be wrong, as the plugin's own footer says, and recipients cannot check it. In the skill's words, "That combination does not get to skip review."

**What changes when a message cites law or names a deadline?**
For any message containing citations, deadlines or compliance conclusions, Claude is told to warn the user that the citations are unverified and have not been confirmed as current. It then offers to add a "verify before acting" line.

**Could one matter's files leak into another's?**
With matter workspaces enabled under `## Matter workspaces` in the practice-level CLAUDE.md, the skill loads the active matter's `matter.md`, writes to `~/.claude/plugins/config/claude-for-legal/regulatory-legal/matters/<matter-slug>/`, and never reads a different matter's files unless `Cross-matter context` is `on`. If no matter is active, the user is asked to run `/regulatory-legal:matter-workspace switch <slug>` or say `practice-level`.

**Do in-house users see any of this?**
By default they do not, because workspaces are disabled for them and practice-level context applies.

**Does gap-surfacer touch the comment tracker?**
It does not read or cross-reference `comment-tracker.yaml`. That sibling of `gap-tracker.yaml` is owned by the comments skill, which records user-initiated comment decisions there, while reg-feed-watcher adds notices of proposed rulemaking (NPRMs) automatically. A schema change to that file means updating both of its actual consumers.